Hosting the MCP tunnel stack for Claude Enterprise in your own registry starts outside that registry: the release gets verified at the public addresses before anything is copied. After verification, transfer it by digest. The tool has to keep the digest, and `crane copy` is one that does. The deployment is then changed to use the copied images. Treat this private registry setup as part of your upgrade routine too, and copy each new release's images over before you upgrade.